**Q: Finance wants 30% off our Claude API spend. Halving `max_tokens` is a one-line change. Any reason not to?**

It probably won't deliver the saving. `max_tokens` caps one response, but the model never sees the number, so it does not economize. Turns that needed more room get discarded, and you are still billed for them. Retries seldom rescue the plan: most capped attempts fail again at the same cap, and a retry at a higher cap adds the price of the wasted attempt. On an Anthropic repository-task benchmark, Claude Opus 5.5 cost $5.38 USD per solved task at list prices at both 16,384 and 64,000. To spend less, lower the effort setting, which governs thinking, tool calling, and self-verification, and which the model can see.